**Troubleshooting notes for the Skills cookbook**

The Skills cookbook in anthropics/claude-cookbooks is a set of Jupyter notebooks for generating documents with Claude's Skills feature. Its CLAUDE.md records several known problems and their fixes.

**The SDK may be too old.** The cookbook needs Anthropic Python SDK 2.0.0 or later. Print the version, upgrade if necessary, and restart the Jupyter kernel after upgrading.

```bash
python -c "import anthropic; print(f'SDK Version: {anthropic.__version__}')"
pip install "anthropic>=2.0.0"
```

**Every request requires code execution.** This happens when the Skills beta is set on the client itself, as in `Anthropic(default_headers={"anthropic-beta": "skills-2025-10-02"})`, because default headers affect all requests. The remedy is to pass the betas on the individual request:

```python
response = client.beta.messages.create(
    betas=["code-execution-2025-08-25", "files-api-2025-04-14", "skills-2025-10-02"],
    ...
)
```

**The file ID is hard to find.** A Skills response does not share the structure of a standard Messages API response. The identifier of a generated file is nested at `bash_code_execution_tool_result.content.content[0].file_id`. Calling `extract_file_ids(response)` from the cookbook's `file_utils` module handles the beta response structure, and the same module offers `download_all_files`.

**The error reads `'FileMetadata' object has no attribute 'size'`.** The object that `client.files.retrieve_metadata(file_id)` returns stores the file size as `size_bytes`. Its other fields are `id`, `filename`, `mime_type`, `created_at`, `type`, `downloadable` and `expires_at`.